**Q: Zoom web Meeting SDK, Client View: which calls handle breakout rooms and virtual backgrounds?**

Breakout rooms have three methods on the `ZoomMtg` object, one each to create, open and close them, and the virtual background has one. Client View is the full-page integration of the Zoom Meeting SDK for Web, and the zoom-meeting-sdk-web skill in the partner-built Zoom plugin shows the calls as follows:

```javascript
// Breakout rooms
ZoomMtg.createBreakoutRoom({ rooms: [...] });
ZoomMtg.openBreakoutRooms({});
ZoomMtg.closeBreakoutRooms({});

// Virtual background
ZoomMtg.setVirtualBackground({ imageUrl: '...' });
```

`createBreakoutRoom` is singular and takes a `rooms` array, while the open and close methods are plural and take an empty object. `setVirtualBackground` takes the image location in `imageUrl`. The skill also lists virtual backgrounds among the features that SharedArrayBuffer enables.